One small file to summarize is a simple job, and in Claude Managed Agents it does not warrant multiple agents. The same goes for an agent whose cost must be held down, as tokens are spent by each agent in a run. The picture changes when the work has many pieces: several hundred documents under review, a claim to check against many sources, or a step applied item after item. Work shaped like that is what dynamic workflows are suited to.